The Canvas API is the Zoom Video SDK rendering path in which the SDK draws video directly to an app's window on Windows. Its performance profile, as described in the Windows Video SDK guide of the partner-built Zoom plugin in Anthropic's knowledge-work-plugins repository, has three points. Rendering carries zero CPU overhead, the SDK handles all optimization, and the video scales automatically when the window is resized.